**"Use extremes" in the typography-only prompt**

"Use extremes" is a line in the typography-only prompt, the font-focused system-prompt block from the Claude Cookbook guide "Prompting for frontend aesthetics" (October 21, 2025). It sets two targets for the frontends Claude generates. Font weights should contrast 100/200 with 800/900 rather than 400 with 600, and text sizes should jump by 3x or more rather than 1.5x. The line reads:

```text
**Use extremes:** 100/200 weight vs 800/900, not 400 vs 600. Size jumps of 3x+, not 1.5x.
```